**The CoinGecko Connector for Claude: An Overview**

The CoinGecko connector is an integration listed in the Claude marketplace on claude.com. It feeds live cryptocurrency market data into Claude, and its listing sums it up as "Live crypto prices, charts, trends, and sector rankings, powered by CoinGecko."

Its data can be read at two scales. The narrower scale is the individual coin. According to the listing, the connector supplies real-time prices, market cap, trading volume and rank for 20,000+ coins. The same coin can also be followed backward in time, because the connector charts price history over any date range and can report what a coin traded at on a specific day in the past.

At the wider scale, the subject is the market as a whole. A global snapshot tracks the overall crypto market. The connector also shows which sectors and narratives are leading, and the listing gives DeFi as its example of one. For the current day, it surfaces the coins that are trending along with the top gainers and losers.

These two scales answer different kinds of questions. Someone who wants a coin's present rank or its price on an earlier date is working at the coin level. Someone who wants to know which sector is ahead, or which coins rose and fell most today, is working at the market level. The CoinGecko connector covers both inside Claude.